Selecting **Public key / Private key** on an Okta service app sets its client authentication to `private_key_jwt`. In Claude API Workload Identity Federation this is the keyless setup, in which the workload stores no shared secret. The option comes with one registration task: the workload's public JWK must be registered with Okta. A client secret remains an alternative, on the condition that the workload's environment can store one securely.